# Questions and answers: recent additions to the Anthropic TypeScript SDK

**Does the SDK have a helper that picks up a turn that ended early?**
Yes. `betaAutoResumeMiddleware`, added in version 1.25.0 on 2026-12-22, is a middleware that resumes a turn that stops early. With that release, threads could also resume a turn from its token.

**Can a custom tool's input schema be a plain map?**
It can. The SDK's types began accepting a plain map there in version 1.21.0 (2026-12-14).

**Do traces show what kind of refusal occurred?**
The client's OpenTelemetry spans gained the refusal category in 1.21.0.

**Which version supports creating or renaming a Claude Tag Bundle?**
Version 1.25.0 added both operations, together with support for Bundle credentials and domains. Read-only repositories for Bundles are older and date from 1.21.0.

**What does `none` mean for a Workspace's `safeguards_storage`?**
It is the value for zero data retention. Version 1.23.0 added it on 2026-12-18.

**When did the MCP-related error codes appear?**
MCP stands for Model Context Protocol. `mcp_server_name_invalid` came with 1.21.0, and `organization_mcp_servers_disabled` followed in 1.23.0. Two further error codes were part of 1.23.0: `organization_media_urls_disabled` and `schema_compilation_rate_limit_exceeded`.